When Claude finds nothing wrong with a comment, Anthropic's Python moderation example supplies empty defaults: an empty list `[]` for the violated categories and `None` for the explanation. The switch is `contains_violation = assessment["violation"]`, taken from Claude's parsed JSON reply. If it is true, the code calls `assessment.get("categories", [])` and `assessment.get("explanation")`. A caller unpacks the flag, the categories and the explanation, in that order, from `moderate_message`:

```python
violation, violated_categories, explanation = moderate_message(
    comment, unsafe_categories
)
```